**If the breaker trips during a busy hour, will thousands of events flood our monitoring? Asking before I wire Inference hooks into it.**

You get a single event. In Claude Enterprise Inference hooks, the circuit breaker stops enforcement after sustained failures attributable to your AI security server, and each trip writes one `inference_hooks_circuit_breaker_tripped` activity to the organization's Activity Feed. The count follows trips, no matter how many requests were affected.

That makes it a practical alert trigger for tooling your security team or vendor already operates, for example a SIEM that ingests the feed. Check one prerequisite first: the activity is recorded only if the Compliance API is enabled for your organization.